**I belong to two Anthropic orgs. How does the Verification Portal decide which one gets the cloud account, and how do I tell which I'm in?**

The AWS account, Google Cloud project, or Azure subscription is linked from whichever organization you're signed in to. Look at the bottom of the Verification Portal's sidebar, where the current organization's name appears. Clicking the name lets you select a different one.

Check this before you link, because you can't move the account to another organization yourself. One caution about switching: if you offer Enterprise Frontier Safeguards (EFS) to customers, selecting your internal organization can block the link until that organization is linked to the one serving your customers.